An architecture studio's tool for summarizing building-material catalogs hits a wall when it tries another model. The Claude API answers with a 400 `invalid_request_error`: "In order to access this model, your organization or workspace must have data retention enabled." The studio has a legacy zero data retention (Legacy ZDR) arrangement and would rather leave it as it is.

The error means that the model requires 30-day data retention and the arrangement doesn't cover it. Two general routes avoid the error while keeping zero data retention:

1. **Change the model.** Pick one without a retention requirement, such as Claude Opus 5.5 (`claude-opus-5-5`).
2. **Use Enterprise Frontier Safeguards.** This route is open only if the organization qualifies for it.

If the rejected model is Claude Opus 5.6, the studio can also check whether it can become eligible under Legacy ZDR.